# Decision guide: which URL and credentials for Respond to Review Case

The beta Respond to Review Case endpoint sends your conclusion on a compliance review case, a record of messages that Anthropic flagged for your organization to review. The base URL and authentication depend on where you use Claude. Each command below sends the same minimal body, and `CASE_ID` holds the case's `rvc_...` ID.

**If you call the Claude API directly**, use `api.anthropic.com` with a bearer token. An Admin API key with the `write:compliance_review_cases` scope can make this call.

```bash
curl https://api.anthropic.com/v1/compliance/review/cases/$CASE_ID/respond \
    -H 'Content-Type: application/json' \
    -H 'anthropic-version: 2026-10-21' \
    -H "Authorization: Bearer $ANTHROPIC_API_KEY" \
    -d '{"determination": "no_violation"}'
```

**If you use Claude Platform on AWS**, the host includes your region. Sign with `--aws-sigv4`, pass your AWS keys with `--user`, and add headers for the session token and workspace ID.

```bash
curl https://aws-external-anthropic.$AWS_REGION.api.aws/v1/compliance/review/cases/$CASE_ID/respond \
    -H 'Content-Type: application/json' \
    -H 'anthropic-version: 2026-10-21' \
    --aws-sigv4 "aws:amz:$AWS_REGION:aws-external-anthropic" \
    --user "$AWS_ACCESS_KEY_ID:$AWS_SECRET_ACCESS_KEY" \
    -H "x-amz-security-token: $AWS_SESSION_TOKEN" \
    -H "anthropic-workspace-id: $ANTHROPIC_AWS_WORKSPACE_ID" \
    -d '{"determination": "no_violation"}'
```

**If you use Google Cloud (Anthropic managed)**, the URL names your project, and `gcloud` supplies the bearer token.

```bash
curl https://claude.googleapis.com/v1/projects/$ANTHROPIC_GOOGLE_CLOUD_PROJECT/locations/global/claudeOrganization/invoke/v1/compliance/review/cases/$CASE_ID/respond \
    -H 'Content-Type: application/json' \
    -H 'anthropic-version: 2026-10-21' \
    -H "Authorization: Bearer $(gcloud auth application-default print-access-token)" \
    -d '{"determination": "no_violation"}'
```

The endpoint treats `anthropic-version` and `anthropic-beta` as optional headers. All three URLs end in the same path, `/v1/compliance/review/cases/$CASE_ID/respond`.